**Q: Our git marketplace's `marketplace.json` lists a plugin at `./plugins/formatter`, and the project's settings enable it. I've added the marketplace. Can I try the plugin in Claude Code without installing it, including from a script?**

Yes. A plugin listed by a relative path in the `marketplace.json` of a git marketplace you've added can load without an install.

In a session, run `/reload-plugins`. That loads the plugin for the current session only.

For a script, set `CLAUDE_CODE_SYNC_PLUGIN_INSTALL=1`, which loads the plugin for one non-interactive `-p` run.

To have it load at session start, install it from a shell in the project:

```shell
claude plugin install <name>@<marketplace> --scope project
```